No organization credits are consumed when an administrator questions Claude through the panel built into the Claude for Government admin portal. That panel is named Ask Claude, and it covers questions about Claude for Government and about the administrator's own deployment. An organization owner who is watching the organization's credits can keep asking there without reducing them.